Sofia's field-inspection agent should search past notes and add new lines to them, and nothing more. So far she has relied on a system prompt sentence asking it not to erase anything.

The memory toolset of Claude Managed Agents on Amazon Bedrock (beta) lets her set this in configuration. In the `memory_toolset_20261030` entry of `tools`, the optional `default_config` applies to all memory tools, with `enabled` defaulting to true and `permission_policy` to `always_allow`. The optional `configs` array overrides `enabled` and `permission_policy` for individual tools.

```json
{
  "type": "memory_toolset_20261030",
  "default_config": {"enabled": false},
  "configs": [
    {"name": "memory_search", "enabled": true},
    {"name": "memory_append", "type": "memory_append", "enabled": true}
  ]
}
```

Each `configs` entry identifies its tool with `name`, and at most one entry per tool is allowed. The `type` field inside an entry is optional and must equal `name` when sent. `memory_append` writes, so it needs a store attached `read_write`.